The README for `docket-watcher`, a court docket monitoring template for Claude Managed Agents in Anthropic's anthropics/claude-for-legal repository, warns that "computed deadlines are leads, not calendar entries." The agent only recommends a deadline. Before a date is docketed, a licensed attorney must verify it against the controlling local rule, standing order and case management order. The reason the README gives is that missing a court deadline has malpractice consequences.